**Google Cloud and Anthropic-hosted Foundry: the full model list**

Claude Models on Google Cloud (Anthropic managed), Claude Models on Google Cloud (Google managed) and Microsoft Foundry (hosted on Anthropic) match the Claude API in their support for the browser and computer use SDK toolsets, the Python and TypeScript classes that let Claude operate a browser or desktop. Support is in beta through the Messages API and covers 14 models: Claude Fable 5.2, 5.1 and 5; Claude Mythos 5.2, 5.1 and 5; Claude Opus 5.6, 5.5, 5 and 4.8; Claude Sonnet 5.6, 5.5 and 5; and Claude Haiku 5.5.